**Decision guide: which browser use member should inspect the page?**

Claude's browser use tool (`browser_toolset_20260801`, declared in the `tools` array of a Messages API request) has five members, all enabled by default, that let Claude look at a page in the browser your application runs. They return different things, and the right one depends on what the next step requires.

**The structure of the page is needed.** `read_page` returns the accessibility tree as text and tags each element with a reference such as `[ref_2]`. Its `filter` sets the coverage:

| `filter` | Elements returned |
| --- | --- |
| omitted | Every visible element |
| `"interactive"` | Visible interactive elements only |
| `"all"` | Also elements outside the viewport |

**One control is needed and it can be described.** `find` takes a natural-language `query`, for example `"search field"` or `"add to cart button"`. It returns at most 20 matches, tagged in the same format that `read_page` uses.

**The prose matters more than the controls.** `get_page_text` returns visible text as plain text and gives priority to the main article content. Articles, documentation and other text-heavy pages are its intended use, and its only parameter is the optional `tab_id`.

**The appearance matters.** `screenshot` captures the viewport and returns an `image` block.

**A detail is too small to read.** `zoom` crops and upscales one `region`, written as `[x0, y0, x1, y1]` in viewport pixels, which suits small text or controls:

```json
{ "region": [400, 120, 720, 260] }
```

Of these five, only `screenshot` and `zoom` must return an `image` block. The other three answer with a `text` block, to which the executor may add an image.